**Q: Can I put my secrets in the vault YAML so that `ant apply` syncs them? And what happens to them if I remove the vault?**

Secrets don't go in that file. The Anthropic CLI's `ant apply` manages Claude Managed Agents vaults as containers only. A file such as `vaults/team.yaml` holds `display_name` and optionally `metadata`, and it creates and renames the vault. Credentials are added separately, with `ant beta:vaults:credentials create` or through an SDK. `ant apply` never reads or diffs them, so credential changes don't appear in its plan.

Removal does affect them. Removing a vault with `--prune` archives it, and archiving purges its secrets. A coding agent running `ant apply` for someone should never add `--prune` on its own.